**Delete a Vault on Google Cloud (Anthropic managed)**

Delete a Vault, a beta endpoint, is called on Google Cloud (Anthropic managed) at the host `claude.googleapis.com`. The URL path holds the Google Cloud project, the location `global`, the workspace ID and the vault ID. The request uses `DELETE` with the version and beta headers shown here:

```bash
curl https://claude.googleapis.com/v1/projects/$ANTHROPIC_GOOGLE_CLOUD_PROJECT/locations/global/workspaces/$ANTHROPIC_GOOGLE_CLOUD_WORKSPACE_ID/invoke/v1/vaults/$VAULT_ID \
    -X DELETE \
    -H 'anthropic-version: 2026-10-21' \
    -H 'anthropic-beta: managed-agents-2026-04-01' \
    -H "Authorization: Bearer $(gcloud auth application-default print-access-token)"
```